After a Claude Desktop update, a lab manager gets his weekly supply reminder twice and sees two projects with the same name. When his institute moved to the Enterprise Admin Console on an earlier release, he had projects and a scheduled task but no sessions, nothing came over, and he rebuilt them by hand.

Claude Desktop 5.1231.0 brought over the work of users who had projects, scheduled tasks, or instructions but no sessions. A device that migrated earlier gets it on first starting that release or a later one, if **Automatically import earlier third-party sessions** is on.

Projects and scheduled tasks that the user made again appear twice, and a migrated task that was turned on runs as well as the new one. It can arrive on the **Auto** permission mode unless `autoModeEnabled` is `false` when the device updates. He should review his scheduled tasks for duplicates.